A release engineer for a hotel booking platform rebuilds a vendor container with the company proxy's root certificate inside. He then points his signature-checking script at the rebuilt copy, expecting the vendor's signature to carry over.

It doesn't carry over for MCP tunnel images in Claude Enterprise. Anthropic signs the published `tunnel-gateway` and `tunnel-client` images, but an image built on top of them with a forward proxy's certificate authority (CA) certificate has no signature from Anthropic. The cosign check therefore covers the published images only.

The engineer should verify the published release first and keep its digests. He then builds from those verified digests, pushes the results to his own registry, and pins the deployment to the digests of his builds. Keeping the rebuilt images current is his team's responsibility.